Claude Models on Google Cloud (Google managed) is the Google Cloud variant whose data processor is the cloud provider. Its retention and compliance controls, including any equivalents to Anthropic's zero data retention (ZDR) and HIPAA readiness, are described in that platform's own policies, not in Anthropic's Claude API retention policy. The sibling offering, Claude Models on Google Cloud (Anthropic managed), has Anthropic as processor.